`continueOnBlock: true` is set on a Claude Code prompt-based hook (`type: "prompt"`, decided by a Claude model) to change what follows an `"ok": false` decision on `PreToolUse` or `PostToolUse`. On `PreToolUse` the tool call is denied and the `reason` returns to Claude as the tool error, so it can adjust and continue. On `PostToolUse` the `reason` is fed back to Claude and the turn continues. Without the setting, both events end the turn and show the `reason` in the chat as a warning line.

```json
{ "type": "prompt", "prompt": "...", "continueOnBlock": true }
```